**Decision guide: which Claude Tag reply mode can this channel have?**

The reply mode sets how Claude takes part in a Slack channel. Before storing one through the Claude Tag API, which is in beta and limited to Claude Enterprise organizations, match your goal to what the channel permits.

**You want a thread session under each new top-level message from a workspace member.** That is `thread`. Your organization might not have it at all. If it does, rule out three kinds of channel, where the mode is never offered: code channels (those started from another channel), channels shared with another organization or across workspaces, and channels where Claude has not yet been used. Setting the channel up in the same request does not get around the last rule.

**You want Claude to keep reading the channel without stopping on its own.** That is `always_awake`, and its availability varies by channel. A channel with no stored mode can already start there if a person attached it to an on-call setup before Claude's first use, and that person is free to select a different mode.

**You want replies when a person @-mentions Claude.** Store `{"type": "mention_only"}`.

**You want the default.** A channel with no stored mode runs as `automatic`, provided that nobody chose a mode in Slack or made the on-call attachment described above. Its JSON shows `null`, and a read of what applies gives the source as `default`.

**The channel can't store a mode.** Some channels can't, possibly including one stored under an Enterprise Grid's ID. There the mode is whatever people choose in Slack, so ask the channel's members to set it.